When a user of Anthropic's IP Counsel plugin asks to "remove" an IP type, such as design or trade secret, from their practice profile, the section is supposed to stay in place. Claude is instructed to mark it `[Not currently in scope]` and describe what drops out as a result, never deleting it. Claude is also meant to handle a single change per pass instead of repeating the full setup interview. Both rules are guardrails of the `/ip-legal:customize` skill in the ip-legal plugin of the claude-for-legal GitHub repository.